Tool use, also called function calling, is the Claude Platform capability that lets Claude call functions. Those functions come from two places: a developer can define them, or Anthropic can provide them. With tool use, an application built on the Claude API connects Claude to external tools and APIs, such as a developer's own weather lookup function or the web search tool that Anthropic supplies.